Getting from a Claude API response to printable strings in Java takes two steps per block: narrow the block to a variant, then read its string. The items in `client.messages().create(params).content()` are `ContentBlock` values, and narrowing them gives an `Optional<T>` that works with either `.stream().flatMap(...)` or `.ifPresent(...)`. The narrowing methods are `block.text()` and `block.thinking()`. After that, a text block exposes its string as `t.text()` and a thinking block as `t.thinking()`.

```java
Message response = client.messages().create(params);

response.content().stream()
    .flatMap(block -> block.thinking().stream())
    .forEach(t -> System.out.println(t.thinking()));

response.content().stream()
    .flatMap(block -> block.text().stream())
    .forEach(t -> System.out.println(t.text()));
```